**Limited and Unrestricted Networking in `anthropic_beta_environment`**

In the Anthropic Terraform provider, the resource `anthropic_beta_environment` offers two environment types under `config`: `cloud` and `self_hosted`. Network settings belong to the first, since `config.cloud` takes `networking` and `packages` while `config.self_hosted` documents no nested attributes.

The network configuration policy, `config.cloud.networking`, has two optional policy types, and they differ in how much there is to configure. The `unrestricted` type has no nested attributes. The `limited` type has three, compared below.

| Attribute of `limited` | Type | What it controls | Default |
|---|---|---|---|
| `allowed_hosts` | List of String | The domains the container can reach | None documented |
| `allow_mcp_servers` | Boolean | Outbound access to MCP server endpoints configured on the agent, beyond those in `allowed_hosts` | `false` |
| `allow_package_managers` | Boolean | Outbound access to public package registries (PyPI, npm, etc.), beyond those in `allowed_hosts` | `false` on creation |

Both Booleans extend access past the `allowed_hosts` list, but toward different destinations. One concerns the agent's MCP server endpoints and the other concerns public registries. Only `allow_package_managers` has a documented tie to another setting: it must be `true` when `packages` are specified.

All three attributes behave alike when they are taken out of a configuration, in that each keeps its current value. The enclosing policy follows a similar rule, because omitting `networking` on update preserves the existing value.